**Checklist before my first call to self-hosted Managed Agents?**

*Platform team runs the server. I just write client code. What do I need in hand?*

Calling the API on self-hosted Claude Managed Agents has three prerequisites:

1. **A running server.** It is started either with the quickstart stack or as a Kubernetes deployment. In your case the platform team has handled this.
2. **Access to that server.** When someone else operates it, ask them for its address and how you should authenticate. The answer may be single sign-on, in which case ask about logging in from a terminal.
3. **The `ant` CLI.** Install the latest version.

With those ready, you point the SDK or `ant` at the server through `ANTHROPIC_BASE_URL` and `ANTHROPIC_API_KEY`.